**`status`: splitting a slow tool's answer across two messages**

`status` is an optional field on a Claude API `tool_result` block that supports async tool calls. With it, your code can respond to a slow custom tool's call while the tool is still working, then send the real result in another `tool_result` block in a later message. The first block still has to follow the `tool_use` message immediately. Async calls also place further requirements on the request and on your loop beyond this field.